**Q: I've never used one of these Claude add-ons before. With the Cottages plugin, do I need to pick filters from menus, or can I just say what sort of place I'm after? And how much does it actually have to choose from?**

According to its listing in the Claude marketplace, the Cottages plugin invites you to describe what you're looking for in your own words. It then shows what's available from what the listing calls "over 18,000 quality-checked cottages across the UK." The conversation can continue after the first results: the listing says that if you need more information or want to check other options, you can simply ask. The cottage count and the "quality-checked" description are the listing's own claims.